On the first slide of an investment banking company profile, the lower pair of quadrants gets more height than the upper pair: 3.5 inches starting at y=3.7, against 3.0 inches starting at y=0.6. Width does not vary, since all four measure 4.7 inches across, arranged in one column at x=0.3 and another at x=5.0. These PptxGenJS coordinates, for a slide 10 by 7.5 inches, come from fsi-strip-profile, Anthropic's strip profile skill in the investment-banking plugin of the anthropics/financial-services GitHub repository.